**Q: This is my first hire, so I have no job post, no interview guide, nothing. Is Claude still going to ask me about merging formats?**

No. The merge question is what Claude asks when your existing document lacks parts that appear in the skill's reference file, and it only applies if such a document exists. When Phase 2 finds nothing, the job-post-builder skill in Anthropic's Small Business plugin tells Claude to build from scratch, with that phase's reference file serving as the full template. The skill's reasoning is that there is nothing to merge with, so no question is needed. This holds for the job post in Phase 3, the interview guide in Phase 4 and the offer letter in Phase 5.